Before her team hands coding jobs to Claude in the cloud, Fatima, an engineering manager at a language-learning company, asks a plain question: where does the work run, and what limits apply to it?

For Claude Code on the web, now called cloud sessions, Anthropic's answer is a sandbox, an isolated environment in which a task runs. Its October 20, 2025 announcement stated: "Every Claude Code task runs in an isolated sandbox environment with network and filesystem restrictions."

The statement covers every task, so it applies to a one-line fix as much as to a larger change. It also names two kinds of restriction, one on the network and one on the filesystem. For more depth on Claude Code's sandboxing approach, Anthropic pointed readers to its engineering blog and its documentation.